The best fit for Claude Managed Agents, Anthropic's beta agent harness on managed infrastructure, is long-running, asynchronous work. "Long-running" here means a task that takes minutes or hours and involves multiple tool calls before it finishes. Researching a topic across many web pages and then writing the findings to files is one example of a task with that shape.